A developer at a marketing agency keeps getting requests for new assistants: one to research competitors, one to draft outreach messages, one to look up campaign numbers. Writing each from scratch is slow.

The modular composition pattern in Anthropic's guide "Building effective AI agents" addresses this by building agents out of predefined parts. Such a system might have separate modules for web search, database queries and email composition. Alongside them it might hold prompt templates for different reasoning styles (analytical, creative, technical) or for different roles. With these in place, a developer can define the needed agents quickly during development and select resources from what already exists. In the agency's case, the competitor researcher could pair the web search module with the analytical template, while the outreach assistant could pair email composition with the creative one.